The on-call runbook for a parking-garage operator's Claude assistant has two separate entries: "setup stops with 403" and "connector log shows forbidden." The developer who wrote them suspects that they share a cause.

They can. When an organization has a Claude IP allowlist, which restricts access to approved addresses, Anthropic checks the address of a Claude Enterprise MCP tunnel at two points. One is when the setup component runs, and the other is when a tunnel client connects. A missing egress address makes setup fail with 403 at the first point. At the second, the tunnel client logs:

```
HTTP 403 Forbidden
```

Both runbook entries can therefore start with the same check: is the egress address of this cluster, host or forward proxy on the allowlist? If it is absent, an Owner or Primary Owner adds it.